**Q: I'm new to this and writing a small offboarding tool. After I delete a member from our org with the Claude API, what comes back? I'd like to confirm in code that it worked.**

A successful call to Remove User (`DELETE /v1/organizations/users/{user_id}`) returns an object with three fields:

- `type`, the deleted object type. For Users it is always `"user_deleted"`.
- `user_id`, a string with the user's ID.
- `id`, a deprecated string that always has the same value as `user_id`.

Since `type` never varies for Users, your tool can check that it equals `"user_deleted"` and then read `user_id` to see which member was removed from the organization.